After finally connecting a mail server, the developer at a used-car marketplace expected a backlog of alerts. The self-hosted Managed Agents server behind its price-negotiation agents had flagged several sessions in the preceding weeks, and she had dismissed one of them.

No backlog is coming. Risk detection, which reviews sessions and emails when a daily check finds new high-risk ones, never emails about sessions that a daily check found while the server had no `mail` settings. Adding `mail` settings afterward doesn't trigger messages for those earlier finds.

Dismissal has its own rule. Risk detection emails about a session that you dismissed only if a later review flags it again. Unless that happens, the session she dismissed generates no message.